# Design Note: Planning MCP SDK Work Around Acceptance and Soft Freeze

This note is for maintainers of a Model Context Protocol SDK in any language, and it follows the release process in SEP-3398 (accepted 2026-10-14).

**When to start.** Implementation of a SEP, an MCP proposal, should begin as soon as it is accepted. Early implementations and prereleases expose ambiguities and interoperability problems, and those findings should reach the author, sponsor, relevant Working Groups, and Core Maintainers while the proposal can still change. SDK work is not a gate, however: a SEP may become Final with no SDK implementations.

**Why early feedback matters.** Soft freeze arrives 2.5 months before the specification release. At that point release managers publish the frozen scope along with the list of deferred proposals. From then to hard freeze, one month before release, the specification accepts only bug fixes, polish, and clarifications within the frozen scope, and these corrections have to merge before hard freeze. A finding that calls for a new feature or substantial redesign pushes that work to a later cycle.

**What may drop out.** An accepted SEP is not certain to ship in the release being prepared. Two outcomes affect planning:

- Accepted but not finalized by soft freeze: the status remains Accepted, and the proposal is tracked for a later release.
- Still awaiting a decision: the status is unchanged, and the proposal returns to the review queue.

A deferred Accepted SEP does not need its acceptance vote repeated merely because it was deferred. If it is materially redesigned, renewed review is required. Inclusion in a later release still depends on readiness and on that cycle's scope.

**What stays fixed.** The release date is not moved to accommodate unfinished proposals, so the published frozen scope is the target for Tier 1 SDK betas, due 1.5 months before release.